**Q: At an MCP meeting I'd love to compare notes with other vendors on what they charge and what discounts they give. Harmless if it's casual?**

No, pricing is off limits, casual or not. In Model Context Protocol (MCP) Project Meetings, meaning project-related or sponsored meetings, conference calls and other forums, the MCP Antitrust Policy says participants must not, in fact or appearance, discuss or exchange information on an individual company's current or projected prices. The same ban covers price changes, price differentials, markups, discounts, allowances, and terms and conditions of sale, including credit terms. Data that bear on prices, such as profits, margins or cost, are included too. Switching to general terms doesn't help, because industry-wide pricing policies, price levels, price changes and differentials are prohibited topics as well.